An Admin, HR, Market Analyst, or Recruiter role on a paid Ravio plan is what a person must have to use Claude with Ravio's compensation benchmarks through the Ravio MCP. Ravio states this requirement in its Claude marketplace listing. That listing describes the connection as secure and says it places the benchmark data alongside the pay and salary bands belonging to the user.